# Shift handover: database restored, `helm upgrade` still failing

This sample handover follows a database restore of self-hosted Claude Managed Agents on Kubernetes. The encryption key was rotated and an environment key was created after the backup was taken.

**Finished: encryption keys.** The old server logged `sealed under a different encryption key`. Two variables in the `cma-server-keys` Secret were set before it was started again. `CMA_STORE__CREDENTIALS_ENCRYPTION_KEY` holds the newest key. `CMA_STORE__CREDENTIALS_ENCRYPTION_KEYS_RETIRING` holds the key that the server had at backup time, which is the rule for a restore. A redeploy would instead take the new release's value for that variable, if one exists.

**Open: Helm fails while the servers are ready.** The suspected cause is the Job that runs once the servers have started and compares each environment's key with the database. The restored database doesn't contain a key that is younger than the backup, so the comparison fails.

**Next steps**

1. In a second terminal, store the server's Deployment name:

   ```bash
   server=$(kubectl -n cma-server get deployment -l anthropic.com/role=server -o jsonpath='{.items[*].metadata.name}')
   ```

2. Rerun the server's `helm upgrade`. While Helm waits, read the Job's log, using a name from `environments` in the server values file:

   ```bash
   kubectl -n cma-server logs job/$server-environment-<environment-name>
   ```

3. Look for `Secret {namespace}/{name} records key {key}`. If that line appears, remove the Secret that it names:

   ```bash
   kubectl -n <namespace> delete secret <name>
   ```

4. Run the server's `helm upgrade` one more time. It creates the Secret again with a new environment key.

**Caution:** a different error in step 3 means that the Secret stays in place and that error gets fixed.